`networkPolicy.egress.enabled` is the value in the Claude Enterprise MCP tunnel Helm chart that turns on an egress policy for the tunnel pods. Setting it to `true` in `values.yaml` limits those pods' outbound connections:

```yaml
networkPolicy:
  egress:
    enabled: true
```

The setting depends on the cluster. The policy takes effect only when the cluster's network plugin enforces NetworkPolicy.